Entries in `allowedWorkspaceFolders`, the Claude Desktop on 3P (third-party) key that lists the folders Claude can use, take three attributes. `path` is a required string holding an absolute folder path, and its subfolders are included. `isDefaultSelected` is an optional boolean that shows the folder as a chip on the new-task page and skips the trust prompt, though users can remove the chip. `mode` is optional and accepts `rw` or `ro`.

```json
{
  "allowedWorkspaceFolders": [
    {"path": "~/projects", "isDefaultSelected": true, "mode": "rw"}
  ]
}
```